An indie developer, Aisha, is building an MCP client that connects over HTTP to any server a user adds. For a few partner services she already has credentials, but most servers are strangers. Right now she shows everyone a form asking for a client ID.

MCP authorization gives a client two registration approaches and an order for trying them. A client that supports both should proceed like this:

1. Try pre-registration first. It fits when the client already has credentials for this authorization server, as with Aisha's partners.
2. Try Client ID Metadata Documents next. They fit when client and server have no prior relationship, which is the most common case.
3. If neither is available, ask the user to enter the client ID, and the client secret if there is one, of a client registered with the authorization server.

Aisha keeps her form but shows it only at the last step.